**Q: What do I have to configure on Zoom's side before writing any code for the Zoom plugin's backend automation example?**

You configure an app in the Zoom Marketplace. The Zoom plugin's guide "Backend Automation with Server-to-Server OAuth," found in anthropics/knowledge-work-plugins, gives three steps.

First, choose Server-to-Server OAuth as the app type. Second, add the scopes that the guide lists as required, which set what the app is permitted to do: `meeting:write:admin`, `user:write:admin` and `report:read:admin`. Third, collect the three credentials: the Account ID, the Client ID and the Client Secret.

All three credentials are used when the service requests an access token. For more on the flow, the guide points to `oauth/concepts/oauth-flows.md#server-to-server-s2s-oauth`.